**So my test suite takes around four minutes, and Claude Code's shell commands seem to time out after two. Is that adjustable?**

It is. Two minutes (120000 milliseconds) is the default timeout for a foreground Bash or PowerShell tool command, and `BASH_DEFAULT_TIMEOUT_MS` changes it. For five minutes, add this to `~/.claude/settings.json`:

```json
{
  "env": {
    "BASH_DEFAULT_TIMEOUT_MS": "300000"
  }
}
```

Very large values have a side effect. If the number is above the default time limit for background commands, which is 30 minutes, it replaces that default in unattended sessions. The background time limit requires Claude Code v2.1.285 or later.